**Every plugin version suddenly shows a scan error**

A response from Claude Platform's Plugins API can show an error on every scanned plugin version, including versions whose content scan had completed. This happens while scan results are unavailable. The same error also appears when one version's scan could not run at all. Because these two causes look identical, the unavailable result must be checked before any upload, file change or other action is taken. The error in question is `status` `errored` with `reason` `scan_unavailable` in the `content_scan` object, written with a hyphen for requests that send the `ce-plugins-2026-09-01` beta.